**If I bundle my npm dependency into one file inside the plugin, do I skip the reviewer hold in the Claude plugin directory?**

Only part of it. Bundling the package's code removes the finding about a package launcher (a command like `npx` that downloads and runs a package) or about an install. A reviewer hold can still apply, though.

Validation in the developer portal and the scan after submission treat your bundle like any other file in the plugin folder. That includes the size rule: every file that isn't an image or font must stay under 256 KiB, or it's held for a reviewer. Check the bundle's size before assuming you've avoided review.